**Q: We're designing a long-running agent on Claude Opus 5.6. It has to change instructions and shrink context midway. How do we do that without hitting `Invalid signature in thinking block`?**

Make the transcript append-only. That 400 comes from replaying edited history with thinking blocks, and it applies on every account for Claude Opus 5.6, Sonnet 5.6, Fable 5.2 and Mythos 5.2, and with preserved thinking on Fable 5.1, Mythos 5.1, Opus 5.5, Sonnet 5.5 and Haiku 5.5. In place of edits, the Claude API offers mid-conversation `role: "system"` messages and tool-change messages. Turn-scoped reminders use `clear_at`, and you never delete them from the history. For context size, rely on server-side context editing and summary-only compaction.